Priyanka, a freelance C++ developer, is adding Zoom meetings to a client's Windows training tool. Her sign-in call finishes instantly, and she cannot tell whether that means success, failure, or "not yet."

In the Zoom Windows Meeting SDK, the authentication call returns an `SDKError`. The Zoom plugin's authentication guide suggests printing it:

```cpp
SDKError err = g_authService->SDKAuth(authContext);
std::cout << "SDKAuth returned: " << err << std::endl;
```

According to the guide, `0` (`SDKERR_SUCCESS`) is good: the call was accepted, and the app should wait for the callback. The actual authentication result arrives later through `onAuthenticationReturn`. A non-zero value is an immediate error, and the guide's advice in that case is to check the format of the JWT (JSON Web Token).